**URL normalization for MCP credentials in Claude Managed Agents**

URL normalization is applied to a vault credential's `mcp_server_url` and an agent's `mcp_servers[].url` before Claude Managed Agents (beta) matches them. It lowercases the scheme and host, and strips default ports and trailing slashes. Differences in host casing, a default port, or a trailing slash therefore don't prevent a match. A different path, subdomain, or non-default port does prevent one.